Sven, a designer working with a C++ developer on a cooking-class app, asks how the screen could be divided between the person talking and the row of attendees, and what happens when that row is empty.

The Zoom plugin in Anthropic's knowledge-work-plugins repository shows one layout in its Custom UI Video Rendering example for the Zoom Meeting SDK on Windows. With no gallery elements, the active speaker element fills the whole window. Otherwise the active speaker takes the top 70%, and the gallery elements share the bottom 30% in equal widths: total width divided by their number.

```cpp
if (galleryElements.empty()) {
    RECT activeRect = { 0, 0, totalWidth, totalHeight };
    pActiveElement->SetPos(activeRect);
} else {
    int activeHeight = (int)(totalHeight * 0.7);
    RECT activeRect = { 0, 0, totalWidth, activeHeight };
    pActiveElement->SetPos(activeRect);

    int elemWidth = totalWidth / (int)galleryElements.size();
    for (int i = 0; i < galleryElements.size(); i++) {
        RECT r = { i * elemWidth, activeHeight, (i+1) * elemWidth, totalHeight };
        galleryElements[i]->SetPos(r);
    }
}
```

With four gallery elements, each gets a quarter of the width.